Claude Code is an agentic terminal tool that works inside a developer's environment. According to Anthropic's article "How to integrate APIs seamlessly" (October 27, 2025), a developer can describe the API integration they are trying to build, and Claude Code generates the clients for it, meaning the code that calls the API. The article says these clients come with proper error handling and production-ready authentication flows.